**`linked_organization_billing_unavailable` and the bill**

If `linked_organization_billing_unavailable` interrupts a reply that Claude had already started, the interrupted reply costs nothing to you or to the customer. That rule in Claude Platform linked billing (beta) has a boundary: any step that the Claude API request had finished before the cut is still charged, and the customer pays for it. Claude's turn before a web search is one such step.